Managed Agents webhooks let Anthropic push news of a state change to an HTTPS endpoint that you run, which makes them an alternative to holding a server-sent events (SSE) stream open or polling. Each POST is thin: it contains the event type and resource IDs only. The handler therefore fetches the resource for its current state, as in this Python SDK (beta) call, where `data` is the event's `data` object:

```python
session = client.beta.sessions.retrieve(data.session_id)
```